Halfway through retiring a Slack channel for a finished bridge-inspection job, an engineer at a surveying-software firm pauses. The first `terraform apply` has turned off deletion protection. The plan for the next one shows a single resource being destroyed, and she wonders whether that plan tells the whole story.

It doesn't. Removing a channel from Claude Tag (the API for Claude's Slack settings is in beta, for Claude Enterprise organizations only) also deletes configuration that Terraform doesn't show, such as the channel's list of plugins. Removal can't be undone.

Before the second apply, which destroys the `anthropic_beta_claude_tag_slack_channel` resource, she does two things in order:

1. She checks the channel in claude.ai to see what is configured there.
2. She exports any transcripts that she must keep. Transcripts name the channel by its agent ID.

Only then does she delete the resource block and run `terraform apply` again.